**Using your own identifier for a conversation**

At a logistics company, every shipment dispute already has a UUID (a universally unique identifier) in the case system. Adaeze is connecting an agent to that system with the Claude Agent SDK for TypeScript. She keeps an extra lookup table that maps each case's UUID to whatever ID the SDK generated for the conversation, and she would like to drop it.

The `sessionId` option removes the need for that mapping. Version 0.2.33 of the SDK added it to specify a custom UUID for a conversation instead of an auto-generated one. Adaeze can pass the case's own UUID:

```ts
sessionId: "3f2b8c1e-7a4d-4e52-9c61-0d5a8b7e2f14"
```

The option takes a UUID, so a short ticket number or a free-form name is not what it is meant for.